**Q: Our Claude API help-desk bot combines a product manual, the ticket that this session is about, and the customer's latest message. What order suits prompt caching?**

The order you listed, which runs from most stable to least stable.

1. **Never changes:** the manual goes early in the prompt, before any breakpoint (a `cache_control` marker that ends a cached prefix). All sessions share this global prefix.
2. **Changes per session:** the ticket details follow the global prefix and are cached per session.
3. **Changes per turn:** the latest message goes at the end, after the last breakpoint.

The layout follows from prefix matching, where a change invalidates everything after it. If the ticket came before the manual, each new session would invalidate the manual too.